# Lecture notes: from content block to usable value

With structured outputs, Claude returns JSON that follows your schema, and that JSON travels in a text content block of the response. When the schema was sent raw, reading it in the Java, C# and Go SDK patterns takes two moves: locate the text block, then decode its text.

**Java** streams the content, flattens it to text blocks and takes the first. Jackson's `ObjectMapper` and `JsonNode`, from `com.fasterxml.jackson.databind`, do the parsing.

```java
String json = client.messages().create(createParams).content().stream()
    .flatMap(contentBlock -> contentBlock.text().stream())
    .findFirst().orElseThrow().text();
JsonNode contact = new ObjectMapper().readTree(json);
```

**C#** awaits `client.Messages.Create(...)`, unwraps each block through its `Value`, and filters by type.

```csharp
if (response.Content.Select(block => block.Value).OfType<TextBlock>().FirstOrDefault() is { } textBlock)
{
    var contact = JsonSerializer.Deserialize<JsonElement>(textBlock.Text);
}
```

**Go** uses a type switch and lands in a struct. Here `ContactInfo` has fields tagged like `json:"demo_requested"`.

```go
for _, block := range message.Content {
	switch variant := block.AsAny().(type) {
	case anthropic.TextBlock:
		var contact ContactInfo
		json.Unmarshal([]byte(variant.Text), &contact)
	}
}
```

The Java and C# snippets end with a general JSON value, a `JsonNode` or a `JsonElement`. The Go snippet ends with named, typed fields even though its schema was a plain map.

**TypeScript** skips the search. Calling `client.messages.parse()` with `jsonSchemaOutputFormat()` exposes the result as `response.parsed_output`. How much the compiler knows about that value depends on the schema's origin. A schema declared with `as const` gives an inferred type, such as `{ name: string; email: string } | null`. A schema that was imported or generated gives `unknown`.